**Q: We sell to tiny startups and to giant corporations. Would the Small Business plugin's contract-review skill give the same pushback advice for both kinds of customer?**

It is written to tell them apart. The contract-review skill in Anthropic's Small Business plugin instructs Claude to match its recommendations to the negotiating context and the power dynamic between the parties. Pushing back hard on a startup's first-draft agreement is a different matter from pushing back on a Fortune 500 procurement template, which the skill's gotchas file says is often non-negotiable on 80% of its terms. The file's bad example demands a renegotiation from a Fortune 500 company and predicts that "Their legal team will likely accept the change." According to the file, an unrealistic recommendation like that wastes the user's political capital.